A reader of a fact-check from the claude-agent-sdk-demos research agent gets the finding in 1-2 sentences under SUMMARY, followed by a component-by-component breakdown under DETAILED ANALYSIS. KEY SOURCES lists the primary sources that were used, and IMPORTANT CONTEXT supplies any context needed to fully understand the result. Together these four parts sit below the header of the FACT CHECK REPORT template that the `/fact-check` command specifies.